A Cyber Verification Program (CVP) application is submitted once per organization, and only certain roles can submit it. For Claude accounts, the applicant must be an Owner or Primary Owner. For Claude Console accounts, the applicant must be an Admin. Other users in the same organization shouldn't apply separately. The rule is the same for Defense Access, Red Team Access, and Specialized Access.